# Decision guide: is Binder Gauntlet right for this project?

Binder Gauntlet is a Claude Code skill from Anthropic's `anthropics/life-sciences` repository for designing and checking de novo miniprotein binders. Four questions settle whether its guide fits a project.

**1. Does the work fall in scope?** The guide rules out four cases:

- a user who wants a sequence to order without reviewing the models
- a target whose domain of interest has no experimental structure
- antibody or peptide design, for which different tools are used
- any target or purpose outside the user's declared use case

If any of these applies, the guide says it does not suit the work.

**2. Can the team judge the output?** The intended readers are structural biologists, computational biologists and protein engineers in discovery groups, already familiar with binder campaigns. Protein design is not taught. The person running it needs to read a structure and interpret the confidence scores ipTM, pLDDT and interface predicted aligned error. Judgement matters because a confident prediction is no proof of binding.

**3. Are compute and installation help available?** The user must control GPU compute: one GPU machine for the first run, or a Kubernetes namespace or Slurm partition with GPUs for scaling out. Someone must also be able to install open-source design and structure-prediction tools on the machine or in a container image.

**4. Where should the first run happen?** The guide's answer is Route A, meaning Claude Code and the skill on a GPU machine the user controls. A workstation qualifies, as does a cloud instance in the user's own tenant or an interactive session on a cluster node. The authors developed and tested the method on this setup, and they advise starting with one session, one GPU and a fixed time budget.